**No top-level effort set, and the history was just summarized**

Consider a code review bot that never sets effort at the top of its requests and relies on one mid-conversation `role: "system"` message to choose a level. After the bot summarizes its history with Claude's on-demand compaction (beta header `compact-2026-09-04`, select models) and that message is replaced, turns run at the model's default effort. Had the request included `output_config.effort`, they would run at that value instead. Either fallback holds until a later message sets a level, because compaction doesn't preserve per-message effort.